`AssistantMessageParam` represents an assistant turn in a `List<MessageParam>` in the Claude C# SDK. To fill one from an earlier response, convert each block in the response's `Content` into a `ContentBlockParam` built from the block's `Json`, and collect the results with `ToList()`. Here `first` is the result of a previous `client.Messages.Create` call, and the program includes `using System.Linq;`.

```csharp
messages.Add(new AssistantMessageParam { Content = first.Content.Select(b => new ContentBlockParam(b.Json)).ToList() });
```